The `ref` parameter of Validate Plugin Marketplace Repository (Plugins API, Claude Enterprise organizations only) selects the branch or commit to check, and certain values return a 400: an empty string, a value longer than 255 characters, one containing `..`, or one with a character other than ASCII letters, digits, `.`, `_`, `-`, `+`, and `/`. Any other value that is not a 40-character SHA is treated as a branch name. If the repository lacks that branch, the response is a report with `valid: false`, not a 400.